Gross margin by channel over the last four quarters is the kind of question a standard ERP report may leave unanswered. For such cases, Claude can query a merchant's data warehouse with SQL, on a read-only basis. The feature belongs to the Fulfil connector, listed in the Claude marketplace, which connects Claude to the e-commerce ERP Fulfil and its data warehouse.